**Q: If Claude tells our incident channel it found the cause, how do we check that?**

A: The finding should come with the means to check it. The claude-tag-oncall plugin, which gives @Claude Tag its oncall skills in Slack, requires every finding to include the query or link that someone can run to confirm it. The plugin also tells Claude to verify state itself before it calls anything a cause or a fix. The places it names for that verification are the deploy system, the flag service and the live metric. A claim that a deploy caused an error spike, for example, is supposed to follow Claude's own check and arrive with something a responder can rerun.